With HIPAA readiness turned on for a Claude Enterprise organization, or zero data retention (ZDR) in effect for the sessions concerned, browser extension conversations running on users' machines are not captured for the Compliance API. A session that was captured is unaffected by the user deleting it or deleting the scheduled shortcut (a saved prompt that runs on a schedule) behind it. These rules apply to the local sessions of Claude in Chrome.